`assessment_prompt` in Anthropic's Python batch content moderation example for the Claude API is laid out in five parts. An instruction opens it, the messages follow in `<messages>` tags, the unsafe categories come next in `<categories>` tags with one category per line, then the required JSON format, and finally an "Important Notes" list. The first three parts look like this, with `messages_str` and `unsafe_category_str` holding the formatted messages and categories:

```
Determine the messages to moderate, based on the unsafe categories outlined below.

Messages:
<messages>
{messages_str}
</messages>

Unsafe Categories:
<categories>
{unsafe_category_str}
</categories>
```